To learn why a message failed in Claude Desktop on 3P, an administrator first needs the exact error that came back. With Claude Models on Google Cloud (Anthropic managed) as the inference provider, meaning the Anthropic-operated Claude API billed through Google Cloud, that error can come from three places: a connection test run with **Test connection**, the sign-in step, or Google's reply to the failed message. Each error, such as `invalid_client` or HTTP 403, has its own list of settings to check. Google's reply to a failed message appears after clicking **View details** on the error.